Before running `ant` commands against OpenTelemetry destinations on Claude Models on Google Cloud (Anthropic managed), check for leftover CLI credentials. Drop the `--profile` flag, clear `ANTHROPIC_API_KEY`, and leave out the `ant auth login` step. If you prefer cURL or another HTTP tool, point it at the organization-level base URL, recognizable by its `/claudeOrganization/invoke` ending. Whichever route you take, SDK included, the credentials to use on this platform are your Google Cloud credentials.